**How do I see all the permission rules active in Claude Code, and which file each one comes from?**

Run the `/permissions` command:

```
/permissions
```

It opens a dialog for viewing and managing Claude Code's tool permissions. Every permission rule is listed along with the `settings.json` file it comes from, which helps when you need to trace an unexpected prompt or block back to the file that defines it. If auto mode is available to your session, the dialog also includes the auto mode classifier rules, which you view by selecting the **Auto mode** tab. Auto mode is the permission mode in which a classifier reviews actions instead of you.